The Compliance API treats Security posture attestations as read-only. An attestation is a person's recorded statement of how an organization stands on a recommended security control, and the API can read these statements but cannot make them. Making one happens on the Security posture page in claude.ai Organization settings, and it is done by someone who is able to attest.